**My MCP client is getting an SSE event that has an ID but blank data. Isn't that malformed? Should I pass it to my handler or raise an error?**

Neither, because the event is valid. SEP-1699, the Model Context Protocol (MCP) proposal created on 2025-10-22, points out that the server-sent events (SSE) standard explicitly permits `data` to be an empty string.

The appropriate client handling has two parts. Record the event's `id` so it can be used as `Last-Event-ID` when reconnecting, and otherwise ignore the event, which means not calling the event handler callback. Under SEP-1699, servers on the Streamable HTTP transport send such an event right at the start of a stream to prime the client for reconnection. The proposal is a historical record, and the current MCP specification is authoritative.